An interface that a Model Context Protocol (MCP) server sends into a chat cannot read the cookies or local storage of the host application. It also cannot touch the DOM of the parent window, send the parent page to another location, or run scripts in the parent's context. The aim of these limits is to keep the app from breaking out and reaching the host or the user's data. They come from the security model of MCP Apps, which places each app in a sandboxed iframe.